A market research dashboard prompts Claude to copy a supporting quote after every finding. The quotes are long, and the team pays for them as generated output each time.

Turning on citations in the Claude Messages API may reduce that cost. When a `document` block includes `"citations": {"enabled": true}`, supported claims come back with citation objects, and each has a `cited_text` field holding the exact source text being cited. That field is not counted toward output tokens. It appears for plain text, PDF and custom content documents alike.

```json
{
  "type": "page_location",
  "cited_text": "Water is essential for life.",
  "document_index": 1,
  "document_title": "PDF Document",
  "start_page_number": 5,
  "end_page_number": 6
}
```

The team can drop the quoting instruction from the prompt and display `cited_text` under each finding. The API extracts that text directly, which also makes it more reliable than prompted quotes.